# Worked example: importing an export on a new laptop with Claude Desktop on 3P

Priya has a new laptop that runs Claude Desktop on third-party (3P), and her administrator has `enabled` on under `claudeAiImport`. That setting permits three kinds of import: an export file from another device, a claude.ai data export, and earlier sessions on the device. She picks the zip file that she exported from her old laptop.

**Confirmation.** The app asks whether the file is her own, because it can't verify who made it. She confirms. Had she declined, she would have received only her sessions, with the projects and attached files that they use.

**Local MCP servers.** A second dialog lists her servers, up to five for each import, with their full commands and environment variables. She adds two, and Claude Desktop tries to start both right away. On the old laptop she had blocked one server's tool. That block doesn't apply here, because tool permissions aren't imported.

**Projects.** Each project gets a new folder that holds a copy of its files. Claude doesn't follow her project instructions yet, and starts using them after she accepts them.

**Plugins, skills, and scheduled tasks.** Her uploaded plugin, saved skills, and weekly scheduled task all arrive switched off, and they stay that way until she turns them on. If her administrator had set `userPluginUploadsEnabled`, `skillCreationEnabled`, or `scheduledTasksEnabled` to `false`, the matching kind of data wouldn't have been imported.